**Q: We've got a few hundred on-chain wallets to onboard into Tres. Does it all go in one request, and what if a handful fail?**

A batch that size is split up. The `tres-wallets-upload` skill in the TRES Finance plugin for Claude Code tells Claude that when a batch has more than 100 wallets, it should split it into chunks of 50 and call the `updateBatchInternalAccounts` mutation sequentially.

Afterwards, Claude is to parse `validationResults` from the response and surface any `issueType` or `errorMessage` to you. It shows the success count along with any failures, and offers to retry just the failed wallets rather than the whole batch. One related threshold applies earlier in the flow: above 200 wallets, the skill skips the API check for wallets that already exist in Tres.